Working with Claude API resources from a terminal does not require writing a program first. Anthropic provides a command-line tool in which every API resource has its own subcommand, so no resource is left out of the command line. That tool is the Anthropic CLI, and the command to type is `ant`.